A portfolio analyst at a mid-sized fund has already connected a couple of financial data tools to Claude. Before adding another, he wants to know whether it is meant to replace what he has or to sit beside it.

For Canary Data, a plugin on the Claude marketplace, the listing describes it as a companion to other tools. It says Canary "plays well with other financial MCPs," referring to other financial connectors used with Claude, and that together they combine "to make Claude into a world-class investment analyst." The listing's tagline makes a similar pitch: "Perform world-class investment analysis."

These phrases are the listing's own claims about the plugin. What the analyst can take from them is that Canary Data is presented as something to use alongside his existing financial MCPs. If he decides to add it, the listing's "Add to Claude" link is where he starts.